An insurance brokerage has Claude request quotes from a carrier's system, which answers in about six minutes. Brokers read "I've asked for the quote and will compare it when it's back," and nothing follows. The developer's loop exits whenever `stop_reason` is `end_turn`.

The brokerage uses async tools on the Claude Messages API: the application answers a slow call right away with a `tool_result` whose `status` is `"running"`, and it sends a second `tool_result` for that call later. Claude can end its turn while such a call is still running. That response has a `stop_reason` of `end_turn` and no tool call, so a loop that stops there never sends the quote.

The exit test should be whether any call is still running. The API doesn't report running calls, so the application tracks them itself, waits for a result, sends it in a `user` message, and continues until none remain.